**How dictation works on the Claude mobile apps**

Dictation on the Claude mobile apps handles a spoken prompt in two steps. First, the words that the user speaks are converted to text. Second, that text is used to prompt Claude, just as it would be had the user typed those words out. The prompt produced by dictation is therefore a text prompt.